**`grant_type=authorization_code` request parameters**

Setting `grant_type` to `authorization_code` tells the Claude Platform OAuth (beta) token endpoint, `https://auth.claude.com/v1/oauth/token`, to exchange an authorization code. The `POST` body also carries the `code` from the callback, the same `redirect_uri` as the authorization request, the PKCE `code_verifier`, and the client authentication parameters:

```json
{
  "grant_type": "authorization_code",
  "code": "<code from the callback>",
  "redirect_uri": "<same URI as the authorization request>",
  "code_verifier": "<PKCE code verifier>",
  "client_id": "<client ID>",
  "client_assertion_type": "urn:ietf:params:oauth:client-assertion-type:jwt-bearer",
  "client_assertion": "<JWT from the identity provider>"
}
```